A request that mentions a "100-day plan", a "post-close plan" or an "EBITDA bridge" uses wording that one private equity skill in Anthropic's anthropics/financial-services GitHub repository triggers on. The same is true of "operating plan", "value creation levers" and "value creation plan". All six phrases appear in the description of value-creation-plan, the skill that guides Claude through structuring a value creation plan for a company after its acquisition.